**`hold_reason="lost"` is written before anything is lost**

`hold_reason="lost"`, together with `on_hold=True`, is saved to the secret store before a refresh token is sent in Anthropic's Python sample for Claude Platform Linked billing (beta OAuth). If the process stops partway through the refresh, the hold remains, so a crash can't lead to a second send. Every later `refresh_connection()` call that loads a held record raises `RefreshOnHoldError` and sends nothing.

```python
if tokens.on_hold:
    raise hold_error(connection_id, f"Reason: {tokens.hold_reason}.")
...
held = replace(tokens, on_hold=True, hold_reason="lost")
save_tokens(connection_id, held)
```

`hold_error()` builds the `RefreshOnHoldError`, `replace` comes from `dataclasses`, and `save_tokens()` writes to your store.